Mei works in finance operations and has heard that customers are reporting wrong charges. She has the Intercom plugin set up in Claude Code but does not know what syntax to type to find those messages. No special syntax is needed for this part of the plugin. Its Intercom Analysis skill, which retrieves conversations and finds recurring themes, triggers automatically when a user asks about their Intercom data in natural language. The plugin's marketplace listing gives two example prompts:

```
What are the top support themes this week?
```

```
Search Intercom for conversations about billing errors.
```

The second prompt fits Mei's problem directly, while the first gives a weekly overview of what customers are contacting support about.